A consultancy's managing partner wants to see which models account for the cost of his team's combined chat and file work, and how many members are active in it. A colleague at another firm described spend charts, but he can't find any in his own Claude Team plan dashboard.

The data is filed under Chat and Cowork unified, the reporting line for the new unified Claude experience that merges chat and Cowork. In the analytics dashboard, "Chat and Cowork unified" can be picked in the Active members chart and in the Spend by model chart, and Total spend shows it as its own line. The missing charts point to a condition: spend charts appear only if usage credits are on. Usage credits bill work beyond a member's seat allowance at standard rates.